**How do you confirm that an MCP tunnel domain or ID fix worked?**

Confirmation comes at the end of deployment. Begin by identifying where the Claude Enterprise MCP tunnel install got its server certificate. If you supplied it, follow the steps in which setup doesn't run. If setup issues it, follow that option's steps, which generally remove the stored domain and rerun setup. Ignore the other option's steps entirely. Once your set is finished, check the corrected value by testing the tunnel with a tool call.